Rahul Sengottuvelu, Chief Technology Officer of Ramp, explained the company's planning horizon on Office Hours with Boris Cherny, a claude.com series, in an episode that covered building with future models in mind. He said: “We’ve tried to build for what comes three to six months down the line, because when you’re building for what's available today, it might already be too late by the time you ship.”